Backend automation that runs on your own Zoom account calls for a Server-to-Server app, according to the `zoom-oauth` skill of the Zoom plugin for Claude. The app requests tokens with the grant type `account_credentials`. Developers may know the pattern as two-legged OAuth (client and server only, with no user), as M2M (Machine-to-Machine), or as the Client Credentials Grant. The skill's own name for this use case is Account Authorization.